**When an intermediary rewrites requests to Claude**

An application can leave its history untouched and still have a gateway, proxy, or library alter the request before it reaches the Claude API. For models with preserved thinking, such rewriting removes the assurance that append-only code has nothing to fix. The way to find out is to set the request that the application produced beside the request that the intermediary sent. Differences in `system`, `tools`, earlier messages, or thinking blocks are what matter for the prefix check.